`build-mcp-app` (version 0.1.0) is a skill in the `mcp-server-dev` plugin, published in Anthropic's GitHub repository anthropics/claude-plugins-official. It helps build an "MCP app" by adding interactive UI widgets to an MCP server. Forms, pickers, dashboards and confirmation dialogs are the examples it names, all rendered inline in the conversation. The skill is meant for use after the `build-mcp-server` skill has settled the deployment model, or when the user already knows they want UI widgets.